**My UGC ad needs three reference images: the creator's selfie plus side and top shots of a sneaker. With that many inputs I assume the prompt has to compose a new frame. Is that right?**

No. The QuickDesign skill in the anthropics/claude-plugins-community repository covers this case in its reference file `avatar-edit-not-regenerate.md`. It tells Claude to keep an edit-style verb for `nano-banana-2` even with an avatar, a product side view and a product top view. An edit-style prompt asks the model to modify the existing selfie, while a compose-style prompt asks it to render a fresh frame. The product images work as they otherwise would: they remain pixel anchors, referenced as `@Image2` and `@Image3`. Only the verb at the top of the prompt changes, so it opens with `Edit @Image1: ...`.